**I asked Claude to tailor a financial services plugin for my firm and it seems finished. Is the new version already on my account?**

One step remains. When Claude makes the changes to one of Anthropic's financial services plugins, it presents the result as a file card. Select **Save plugin** to add the customized plugin to your account.

That flow applies when you ask Claude to do the customizing, for instance to put your firm's terminology and formatting standards into the skill files or to adjust workflow instructions to your team's way of doing analysis. The alternative route is to edit the plugin files yourself, in your own copy of the public GitHub repository where the plugins are published.